So that Word documents print safely, the `k12-lesson-plan-creation` skill in anthropics/k12-teacher-skills never lets a string of digits stand in for a number line or a markdown pipe table stand in for a table. Its `lesson.json` file uses a `number_line` block for the first and a `table` or `data_table` block for the second. Items a teacher shows the class are listed in the lesson plan under Materials and in the phase script, while student pages are limited to their own printed content.